**Q: I've scripted against Grafana for years with numeric IDs. Is there a real reason to move to UIDs?**

Portability is the reason. The grafana-api reference in anthropics/claude-tag-plugins notes that newer Grafana endpoints use string UIDs while older ones use numeric IDs, and it says to prefer UIDs because they survive dashboard export/import across instances and numeric IDs don't. Where both exist, which covers dashboards, folders and datasources, it says to use the `uid/` path, such as `GET /api/dashboards/uid/{uid}`.

While updating scripts, check timestamps too, since time units differ between endpoints: annotations use millisecond epoch, `GET /api/v1/rules/history` uses unix seconds, and silences use RFC-3339.